# The wait tool over the life of a conversation

In the Claude Messages API, a request counts as using async tools when it contains any one of three things: the wait tool (whose name is always `wait`), a running result, or a late result. A running result is a `tool_result` block with `status: "running"`. A late result is a `tool_result` that follows an earlier result of the same call.

**The history decides how long the tool is needed.** While `messages` hold a running or late result, the wait tool must be available after the last message. The state of the calls doesn't matter. A conversation in which every async call ended long ago still carries those results, so the rule still binds it. A request that breaks the rule gets a 400 error whose message includes `must leave the wait tool available after its last message`.

**The definition lives in `tools`.** A mid-conversation `tool_removal` block can withdraw the wait tool, and a `tool_addition` block can return it. The addition works only by reference, with `"tool": {"type": "tool_reference", "name": "wait"}`. A `tool_addition` block can't define the wait tool, so the entry in `tools` has to stay for the reference to name.

**Retiring the tool comes last.** Some error fixes call for removing the wait tool from `tools`. The async calls are first converted into ordinary calls that each have one final result. The wait tool's entry is then deleted, together with every `tool_addition` or `tool_removal` block that refers to it. Wait calls that Claude made earlier, and their results, can remain in `messages`. Removing the wait tool invalidates the prompt cache from the start of the request.